A contributor who has changed one of the custom detekt lint rules for the Anthropic SDK for Java can check the change by running the rules' unit tests. Within the anthropics/anthropic-sdk-java repository, that means targeting the `test` task of the module that holds the rules, `anthropic-java-detekt-rules`, with this command:

```bash
./gradlew :anthropic-java-detekt-rules:test
```